# Design Note: Nullable and Required Columns for Stored Claude Compliance API Activities

An internal tool copies activities from the Claude Compliance API (`GET /v1/compliance/activities`) into one table per activity type. This note fixes which type-specific columns may be empty, based on whether each field is required or optional.

**`org_purview_sensitivity_label_updated`.** This type records a Microsoft Purview sensitivity label being added to or removed from the organization's blocked labels. `label_id`, the label's ID in Microsoft Purview, is required. So is `entra_tenant_id`, the directory (tenant) ID of the Microsoft Entra tenant to which the label belongs. Both become non-null text columns. The `entra_tenant_id` column stays separate from `organization_id` and `organization_uuid`, because it identifies a Microsoft Entra tenant.

**`org_product_data_deletion_requested`.** A row means that deletion of a product's data for all of the organization's members was requested. The `product` column is non-null, as the field is required, and its values are `"claude_duet"` and `"unspecified"`.

**`org_parent_join_proposal_created`.** A row means that an organization parent join proposal was created. `incoming_organization_uuid` and `incoming_organization_id` are each optional and nullable, so both columns allow nulls. They are stored in addition to the common `organization_id` and `organization_uuid` columns, which are different fields.

**`org_sso_seat_tier_assignment_toggled`.** This type records that the organization's single sign-on (SSO) seat tier assignment was toggled. `enabled` is a boolean giving the state after the change and becomes a non-null column. `previous_enabled` gives the state before the change and is optional and nullable. The importer keeps a missing or null `previous_enabled` as null instead of writing `false`, which would claim that the setting had been off.